Note the profile name that appears when you sign in to the `ant` CLI as an admin with `--profile`, for instance to add a Claude API telemetry destination. It identifies the profile you were on before. The sign-in changes the active profile, which affects every `ant` command and SDK client that leaves the profile unspecified while `ANTHROPIC_API_KEY` is unset. Going back takes one command run with the printed name: `ant profile activate`.